**Q: I learn best from working code. My Python call to Claude Sonnet 4.6 passes `thinking={"type": "enabled", "budget_tokens": 10000}`. What's the Sonnet 5.6 version, and which effort strings are valid?**

Claude Sonnet 5.6 rejects that budget with a 400 error, so the Python SDK call uses adaptive thinking plus an effort level:

```python
client.messages.create(
    model="claude-sonnet-5-6",
    max_tokens=16000,
    thinking={"type": "adaptive"},
    output_config={"effort": "medium"},
    messages=[{"role": "user", "content": "..."}],
)
```

The model ID becomes `claude-sonnet-5-6`, the thinking type becomes `"adaptive"` with no `budget_tokens`, and a separate `output_config` argument holds the effort, which controls how much the model thinks. The effort values are `"max"`, `"xhigh"`, `"high"`, `"medium"` and `"low"`. No level corresponds to exactly 10,000 tokens, so start at `"medium"` and test two or three.